**`sendCommand()` and background threads (Zoom Video SDK, Linux)**

`sendCommand()` is the Zoom Video SDK method that sends a custom message over the command channel. On Linux it must not be called directly from a background thread: according to the Zoom plugin's command-channel example, such a call returns error code 2, `Internal_Error`. The fix is to schedule the call on the GLib main thread with `g_idle_add()`. In the example's version, `sendCommandOnMainThread` is the callback that performs the send and `SendCmdContext` carries the SDK pointer and command text.

```cpp
auto* ctx = new SendCmdContext{m_sdk, command};
g_idle_add(sendCommandOnMainThread, ctx);
```